Leak detection for `ANTHROPIC_ENVIRONMENT_KEY` rests with the team that self-hosts Claude Managed Agents (beta) sandboxes. This environment service key authorizes polling an environment's work queue and submitting results back to sessions. Anthropic is able to detect anomalous usage patterns, yet it has no means of knowing that the key itself was compromised. Suspicion is therefore enough to act on: revoke the key right away and generate a replacement.